Reviewing a pull request for a newsroom's fact-checking assistant on Claude Opus 5, two developers can't agree on function names. A slow archive search sends an acknowledgement, then a note that half the clippings are scanned, then the findings. One calls these "reply one, two and three"; the other wants something sturdier.

Async tools on the Claude Messages API supply the vocabulary. The first result of a call is the one in the `user` message directly after the call. Any later result for that call is a late result.

Here the acknowledgement, a `tool_result` with `status: "running"`, is the first result. The halfway note is a late result that also has `status: "running"`, called a progress update. The findings are a late result too, and they end the call. "First" and "late" describe when a result is sent; whether it ends the call is a separate property.